Priya maintains internal tools at a logistics firm and needs a dependable list of the calls Zoom offers for managing a company account. Blog posts she finds disagree about the paths.

The Zoom plugin, a partner-built Claude plugin in Anthropic's GitHub repository anthropics/knowledge-work-plugins, carries such a list in its rest-api skill:

```
partner-built/zoom-plugin/skills/rest-api/references/accounts.md
```

That file describes itself as the authoritative endpoint inventory for the Zoom Accounts API. It mirrors the official Zoom API Hub OpenAPI document for that product area, and its methods and paths are generated from the `paths` object of the API Hub document. Each table row gives Priya an HTTP method, an endpoint path, a summary and an operation ID, so she can copy a path from the table instead of from a blog.